A research assistant for patent searches, built on Claude Fable 5.2, shortens old tool results and refreshes its system prompt on each turn. It kept hitting a 400 saying a `thinking` block "is bound to a different conversation", so the team added a handler that removes thinking blocks and resends. The handler now fires in most long sessions.

The Claude API's history-editing check raises that error when the system prompt, tool list, or an earlier message changed since the block was produced. Stripping thinking blocks, or resending with `thinking.block_binding.prefix_mismatch_behavior: "drop_block"` under beta `thinking-binding-controls-2026-08-01`, gets a failing request through. The lasting fix is in the harness, the code that assembles each request: it should stop editing history. For this team that means leaving earlier messages as sent and keeping the system prompt and tool list unchanged during a conversation.